User profiles on Claude Platform on AWS come with a caveat: their enforcement fields don't always report restrictions and bans. The caveat follows the profiles, which are the records that attribute requests to end customers. Amazon Bedrock and Claude Models on Google Cloud (Google managed) both let you create profiles in a Claude Platform on AWS organization instead of a Claude API organization, and profiles created that way are subject to the same gap in reporting.